**Q: What does the policy-drafting skill in Anthropic's employment-legal plugin say about salary ranges in job ads, non-competes and last paychecks?**

All three appear in the `policy-drafting` skill's table of common topics that vary by jurisdiction, in the anthropics/claude-for-legal repository. According to the skill:

- **Pay transparency:** a growing list of states requires pay ranges in job postings.
- **Non-competes:** they are unenforceable in some states, and the skill points to the hiring-review skill for this topic.
- **Final pay:** timing varies widely.

These entries feed the skill's jurisdictional scan, the step in which Claude checks every state or country in the company's footprint for its own rule on the policy topic.